A golf-course tee-time service is a day away from switching on its own agent server. The reviewer has ticked the box "nothing the agent writes can execute on the server host," reasoning that commands always go to the sandboxes.

For self-hosted Claude Managed Agents, that box is ticked too early. It is true that `cma-server`, the program that serves the API and runs the agent loop, never runs an agent's shell or file tools. Workers run those in your sandboxes, the isolated workspaces that you host.

Dynamic workflows are a separate path. With them, agents write scripts that run in the server's own process, outside any sandbox. Hardening the sandboxes therefore does not cover those scripts. Workflows are also on by default, so a team that never enabled them still has them. The tee-time team should review how workflows run on its server before launch and then correct the checklist.